Pre-loading tool definitions is an option that SEP-2243, the Model Context Protocol (MCP) proposal for Streamable HTTP headers (created 2026-02-04, Final), grants to clients. A client MAY obtain definitions by other means, for example from a previous session or from configuration. It can then emit `Mcp-Param-*` headers, which mirror annotated tool arguments, without calling `tools/list` first. The headers MUST still be constructed from the most recently obtained `inputSchema` for the tool. As a Final SEP, it does not reflect protocol changes made after finalization.